An online bookstore's infrastructure team has an inventory MCP server inside its cluster and wants staff to use it from claude.ai. The values file is ready, the rendered manifests are reviewed, and the team uses plain Helm without GitOps tooling.

For a Claude Enterprise MCP tunnel, the tunnel stack installs with `helm install` (Helm 3.19 or later), pinned to the verified chart version and digest, followed by a rollout check:

```bash
helm install mcp-tunnel \
  oci://us-docker.pkg.dev/anthropic-public-registry/charts/tunnel:<chart-version>@<chart-digest> \
  -n mcp-tunnel \
  -f values.yaml &&
  kubectl -n mcp-tunnel rollout status deployment/mcp-tunnel
```

The release name must keep `mcp-tunnel` in it, so a team with its own naming habits should retain that text. Because of the `&&`, the rollout check on `deployment/mcp-tunnel` runs only after the install command succeeds.